**Decision guide: interpreting an RBAC Group from `anthropic_beta_rbac_groups`**

The Anthropic Terraform provider, in public beta, returns RBAC Groups through its `anthropic_beta_rbac_groups` data source. The cases below cover the choices that arise when reading one entry of its `items` list.

*When a group must be referred to unambiguously,* use `id`, the String ID of the RBAC Group. The `name` String is unsuitable for that job, since uniqueness of names is not enforced.

*When the question is which roles a group has,* read `role_ids`, a List of String containing the RBAC Role IDs attached to that group.

*When `role_ids` comes back as `null`,* draw no conclusion yet. That value signals that role data was temporarily unavailable. Retry the read to find out whether the group has roles attached or whether the list is empty.

*When a group's roles need to change,* go to the admin settings. Role attachment is managed there, and this API exposes it as read-only.

*When the origin of a group matters,* look at `source_type`, a String with two available values. A group provisioned by the identity provider shows `"scim"`. A group created directly, for instance in the organization's admin settings, shows `"direct"`.